**I'm new to this. What does "redlining" mean in the docx skill, and what is that workflow for?**

Redlining is the docx skill's workflow for reviewing a Word document with tracked changes, where insertions and deletions are marked in the file. It lets Claude plan a comprehensive set of tracked changes using markdown first and then implement them in OOXML, the XML that the skill edits inside the .docx file. One warning in the workflow is labeled critical: "For complete tracked changes, you must implement ALL changes systematically." The skill, published as an example in Anthropic's November 2025 article on creating Skills, recommends this workflow by default for someone else's document and requires it for legal, academic, business or government documents.